**My Claude Tag credential says "Not enabled." Did the save fail? Should I paste the key in again?**

The save worked, and you don't need to enter the key again. **Not enabled** means the connector's credential is stored but no allow rule sends it yet. Until that changes, Claude can't use the credential from Slack.

To fix it, click **Enable** beside the credential and confirm. Claude can then reach the credential's hosts with that credential. Connectors are managed in **Organization settings > Claude Tag** under **Claude's access**, and the **Access from** table on the connector's page shows which hosts each credential is sent to, if you want to look before enabling.